**A session showed `running` for ages, and it turned out an async tool call was waiting on us the whole time. Shouldn't a webhook have told us?**

Not necessarily. In Claude Managed Agents (beta), the `session.status_idled` webhook fires when the agent is awaiting input, for example a tool permission approval or a new user message. Async tools behave differently: a call can sit waiting for your answer while the session's status remains `running`. In that situation `session.status_idled` might not fire for the call at all.

So the idle webhook is not a complete signal for pending tool calls. Where async tools are in use, listen on the session's event stream and answer each tool call there as it arrives.